How many tokens did a whole agent run use? With the Claude API the answer is spread over every request in the loop, so the application adds it up as responses arrive. For the traditional tool calling baseline in its programmatic tool calling tutorial, the Claude Cookbook records three measures in Python: API calls made, time elapsed as measured with `time.time()`, and total tokens. The token figure grows by one line per response:

```python
total_tokens += response.usage.input_tokens + response.usage.output_tokens
```

Both numbers come from the `usage` attribute of the Anthropic Python SDK's response object.